A developer picking a model for an agent has two Haiku options, `claude-haiku-4-5-20251001` and `claude-haiku-5-5`, and three Fable options, `claude-fable-5`, `claude-fable-5-1` and `claude-fable-5-2`. Sonnet offers four: `claude-sonnet-4-6`, `claude-sonnet-5`, `claude-sonnet-5-5` and `claude-sonnet-5-6`. Mythos also offers four: `claude-mythos-preview`, `claude-mythos-5`, `claude-mythos-5-1` and `claude-mythos-5-2`. Opus has the most, with seven: `claude-opus-4-5-20251101`, `claude-opus-4-6`, `claude-opus-4-7`, `claude-opus-4-8`, `claude-opus-5`, `claude-opus-5-5` and `claude-opus-5-6`. These are the models supported for sessions, the agent instances of Claude Managed Agents (beta).